**`truncated` at the size limits of tool and text blocks**

`truncated` becomes `true` when a size limit shortens a block in a Compliance API local session transcript (Claude Enterprise, sessions on users' machines). A tool string that exceeds `tool_use_input_max_bytes` or `tool_result_max_bytes` is cut on a character boundary and receives an appended notice, for example:

```
…[truncated; pass tool_result_max_bytes=-1 for the server max]
```

A `text` block, which carries the fields `text` and `truncated`, is always limited to about 1 MiB. No parameter raises that bound, and a `text` block that reaches it is flagged the same way.